In a tabletop role-playing companion, the agent narrates scenes, and the designer wants words to appear as they are written. The developer is listening to live events, yet whole paragraphs land at once. As a stopgap she animates each finished paragraph letter by letter, which only adds delay.

Her code is behaving as designed. In Claude Managed Agents (beta), response text reaches the session event stream as buffered `agent.message` events. Each one is emitted only after the model request that produced it completes, so the text arrives in finished pieces. Showing text while the model is still generating it takes a different mechanism: previewing responses with event deltas. An app that only needs completed text can keep reading `agent.message`; this app's word-by-word narration needs the delta previews.